**Q: I've written `-F file=@somefile` in curl for years. Why does the asana-api skill pipe Asana attachments through stdin instead?**

The reason is how curl parses names. The skill's reference, in Anthropic's claude-tag-plugins repository, warns that curl reads `,`, `;` and `"` in a name as more files and options. For uploads to Asana's `POST /attachments`, it therefore says to send the file on stdin with a plain name that you typed, never as `file=@NAME` and never with the original name in `filename=`.

When someone else named the file, get its path into `$f` with `find DIR -type f`, which skips symlinks, and redirect from the quoted variable:

```bash
-F "parent=TASK_GID" -F "file=@-;filename=report.pdf;type=application/pdf" < "$f"
```